A Maintainer in the Model Context Protocol (MCP) project owns the operational health of an area, which includes test stability, documentation currency, the release process and milestone planning. Maintainers review escalated decisions within the project's escalation timelines and make sure that proposals reaching Core Maintainers are refined and account for ecosystem-wide impact. They mentor Members and sponsor future Maintainers. They also speak for the area's users, represent MCP externally when asked, and take part in roadmap and governance discussions and in the project's GitHub and Discord channels.